**Besides the runner workload, our `spawn-runner` hook creates a couple of other objects, and one of them contains a secret. Any rules for those?**

Handle them the way you handle the workload, with one extra precaution. In Claude Code self-hosted environments (public beta on Team and Enterprise plans), the orchestrator runs the `spawn-runner` hook to start on-demand runners. Name every additional object after the order ID in `CLAUDE_RUNNER_ORDER_ID`, create each one with a separate command, and count its already-exists answer as success, since that signals a redelivered request. For the object that holds a secret, don't print the create command's output on failure. Write a fixed message instead, because what the hook prints to stdout and stderr shows up in the orchestrator's log.